Pauses decided which prompt cache setting was cheapest when Anthropic triaged 20 issues with Claude Fable 5.2. An uninterrupted session averaged $2.18 on the plain 5-minute cache, $2.23 with that cache kept warm by `max_tokens: 0` requests, and $2.66 on the 1-hour cache. At 10% of turns paused, those three came to $4.16, $2.29 and $2.82. With 6 minutes before every turn they were $20.36, $2.50 and $2.61. In both paused schedules the winner was the warmed cache, known as the keep-alive setting.